**I'm comparing `reach` across a plugin's whole version history. How far can I trust the oldest entries?**

Less than the recent ones, for two reasons. First, a version stored before components were recorded can show `reach: null` in the Claude Enterprise Plugins API. Treat that as unclassified, and never as `contained`. Second, the server normally computes `reach` (`remote`, `privileged`, or `contained`) when the version is stored, using the rules in force at that time, so an older version's value can understate how far it reaches. When an old version needs a closer review, you can download its files:

```http
GET /v1/organizations/plugins/{plugin_id}/versions/{version}/content
```